**`version.number` on Confluence Cloud PUT requests**

`version.number` is a field that every Confluence Cloud API PUT to pages, blog posts, comments or properties must carry, set to one greater than the version that was read. The confluence-api skill's endpoint reference in Anthropic's claude-tag-plugins repository calls forgetting this the #1 source of `409 Conflict`. In the body of `PUT /api/v2/pages/{id}`, the field takes this shape:

```
"version":{"number":<version you read + 1>,"message"}
```